So that every new matter intake is triaged against the same frame, the litigation-legal plugin asks company counsel a single time about risk calibration, dispute landscape and writing style. Each default offered along the way may be accepted, edited or left blank for later. These questions make up the In-house path of the `/cold-start-interview` skill in anthropics/claude-for-legal, which applies only to the `in-house` role and is skipped for anyone recorded as `firm-associate` or `solo`.